Delivery Hero entered an experimentation phase for AI tooling in mid-2024, allowing different teams to pilot different solutions. The Claude customer case study on the company says results were promising across the board, but the decentralized approach made it hard to measure success consistently or to push for adoption at scale. Many engineers in Delivery Hero's platform organization remained skeptical about the competitive edge of agentic engineering until late 2025, when a new generation of models changed what was possible.